**What does "feeling around" the edge of Claude's capabilities mean, and why bother?**

It describes a three-part practice: you try something, you see where it stops working, and you ask Claude why. An exercise in Claude Academy's "AI Fluency for Scientists (beta)" course shows it in action. You tell Claude to answer in tables, then open a new chat with memory turned off, where the instruction likely isn't followed. At that point you ask Claude what you would have to do to get tables in future chats. The skill is helpful to build because capabilities change all the time, and this practice lets you find out firsthand where the limits currently are.